It is the last week of term, and Dana must pass four consumer protection cases to students she has never met. She dreads rereading months of call notes to describe each client relationship in her transfer memos.

The legal-clinic plugin in Anthropic's claude-for-legal GitHub repository connects two skills for this job. `/client-comms-log` holds each case's record of client contact, and `/semester-handoff` produces the handoff memos. Those memos read the log's `--summary` output for each case and use it to fill in the communications-history section. Dana can view the same output herself:

```
/client-comms-log [case-id] --summary
```

The result is one paragraph covering the most recent contact, total entries, common medium, open action items on the student side, and any unanswered communications. Continuity is one of the log's stated purposes: the next student should not re-ask the client questions that were already answered.